The Tenant Restrictions list must include the organization that owns the tunnel when you combine Tenant Restrictions, which enforces network-level access control, with a TLS-intercepting forward proxy for a Claude Enterprise MCP tunnel. In addition, `api.anthropic.com` has to stay under interception. Both requirements hold if you exempt the tunnel client from interception, and they hold equally if you inspect all connections.